An organization that wants Claude Desktop Code sessions to connect through its own SSH setup, for example Kerberos sign-in (on Windows too), can have the app run the device's OpenSSH `ssh` program by choosing `system-openssh`. Choosing `builtin` selects the app's own SSH library instead, while `auto` or no value leaves the build's default in place. These are the values of `sshTransport`, a beta setting that v1.52386.0 introduced for third-party (3P) deployments on 2026-09-10.